The same credential works for one report and fails for another at a solar-panel installer. Its developer pulls Claude Code metrics from the company's Claude Platform organization without trouble. When he points that key, which begins with `sk-ant-admin01-`, at the engagement data for the sales staff on Claude Enterprise, he gets nothing usable.

The prefix `sk-ant-admin01-...` marks a Console Admin API key, and that key type cannot call the Claude Enterprise Analytics API. The fix is a second key. A company that uses both the Claude Platform and Claude Enterprise can provision both kinds and use each analytics API for its own data. He keeps the Console Admin API key for the Claude Code Analytics API. He then asks the primary owner of the Claude Enterprise organization to create an Analytics API key in claude.ai, and uses that one for the Claude Enterprise Analytics API.